**How the CLI decides to go through Google Cloud**

Anthropic's CLI doesn't treat a general Google environment as a request to change platforms. A machine that defines just `GOOGLE_CLOUD_PROJECT` leaves `ant` off Claude Models on Google Cloud (Anthropic managed). The change happens when the project, the workspace ID or the location is given through an `ANTHROPIC_GOOGLE_CLOUD_*` variable or a flag such as `--google-cloud-workspace-id` or `--google-cloud-project`. This assumes the latest `ant` (1.43.0 or later); releases older than 1.39.0 disregard the settings.

```bash
export ANTHROPIC_GOOGLE_CLOUD_PROJECT=orders-app
export ANTHROPIC_GOOGLE_CLOUD_WORKSPACE_ID=wrkspc_...
```